**Three screens, three approved wordings**

A catering-order platform mentions its AI model in several places, and each developer has improvised a different phrase. A copy audit turns up the mess a week before release.

Since the feature is built on Claude Managed Agents (beta), the partner branding guidelines supply a short list of allowed references to Claude, each tied to a context:

* "Claude Agent" is the preferred wording for dropdown menus, such as the selector on the quote form.
* "Claude" is allowed within a menu already labeled "Agents".
* "{YourAgentName} Powered by Claude" applies when the partner has an existing agent name. The platform's helper, Sage, becomes "Sage Powered by Claude".

The developer maps every string from the audit to one of these three forms or deletes it, which is also fine because Claude branding is optional for partners.